A school's IT helpdesk bot on Claude Fable 5.2 has two awkward groups of tools. One is a long list of per-device utilities that stay off unless a technician enables them. The other is an inventory MCP server that teachers connect partway through a chat.

One Claude API pattern covers both groups and keeps preserved thinking intact. Preserved thinking is the check that a replayed `thinking` block still matches the system prompt, tools and messages behind it. For a large catalogue the model will mostly never use, not-yet-enabled tools stay out of `tools`. A tool that connects later, whether an MCP server, a plugin or a permission granted mid-session, is treated the same way.

On the turn a tool becomes available, append it with `defer_loading: true`, never as a regular tool. Announce it with a `tool_addition` block in a `role: "system"` message following a user message (beta `mid-conversation-tool-changes-2026-07-01`).